A research lab submits papers to several conference portals, and a graduate student has been attaching each PDF by hand after the Python agent completes the rest of the form.

The browser toolset in the Python SDK (beta) can do that step through `file_upload`, which is off by default. The driver, here the lab's own `MyBrowser` class, must implement `file_upload`. Construct it with four options:

```python
from anthropic.tools.browser import BetaLocalFilePolicy

browser = MyBrowser(
    backend,
    configs={"file_upload": {"enabled": True}},
    confirm=make_confirm(),
    url_policy=url_policy,
    file_policy=BetaLocalFilePolicy(
        upload_roots=["/task/uploads"],
        download_dir="/task/downloads",
        expose_download_paths=False,
    ),
)
```

`make_confirm()` is the lab's own function that returns a `confirm` callable, which answers `True` to run a call or `False` to refuse it. Enabling `file_upload` without one raises a configuration error. `url_policy` is the lab's check on `navigate` URLs. Put only the papers in `/task/uploads`, since the SDK refuses paths outside the upload roots. The policy protects only a browser that shares the SDK process's filesystem.